**Revenue & Segment Breakdown in the S&P Global equity research tear sheet**

Revenue & Segment Breakdown is a compact table in the equity research template of the S&P Global tear-sheet skill. It has four columns and no qualitative paragraph:

| Segment | Revenue ($M) | % of Total | YoY Growth |
|---|---|---|---|
| [Segment A] | | | |
| [Segment B] | | | |

The table is included when the tools return segment data, so that analysts can see which business lines are driving growth. If segment data is unavailable, the skill says to skip the breakdown entirely and not to include a blank or placeholder table.